"Agents can't operate reliably on data that disagrees with itself. Most AI roadmaps underestimate this work, so plan for it explicitly." The warning comes from a CEO whose company found that "product" meant one thing in Salesforce, another in its finance system, and something else in its support systems, largely because vendors use their own taxonomies. The company reconciled that data for its agents on Claude. The speaker is Wain Kellum of Canto, in Anthropic's "Voice of the CEO" customer story.